Elena is preparing for the bar in a state whose law sometimes departs from what most states do. One practice explanation admits doubt about a particular rule and gives a reason, and she is unsure how much weight to give it.

The doubt comes from the law-student plugin in Anthropic's claude-for-legal repository, which writes `[UNCERTAIN: specific reason]` when a skill is not confident on that specific call. Typical cases are a minority rule, a debatable issue-spot, or a jurisdiction the skill doesn't know well. This differs from the plugin's `[VERIFY: claim — check source]` marker, which attaches to a statement presented as likely correct. When Elena sees the uncertain marker, the plugin expects her to read the stated reason, make her own judgment about the point, and check it against the underlying source.